**Avoiding a duplicated message after a thread error**

Blindly resending after an error can put the same user message into a conversation twice. On a beta message thread in the Anthropic TypeScript SDK, a failed `thread.send()` or `thread.stream()` may already have stored the message. In that case the correct retry is an empty `send()`, and otherwise it is a repeat of the original call. To tell the two apart, record the length of `thread.messages` beforehand and see whether it increased.

```ts
const kept = thread.messages.length > lengthBeforeCall;
if (kept) {
  await thread.send(); // no messages
} else {
  // repeat the original send() or stream() call
}
```